**Writing and reading Notion rich text**

Notion rich text, the array of objects that holds most text in the Notion API, has a minimal form for writing:

```json
[{"text": {"content": "..."}}]
```

That is enough because `type` defaults to `text` and annotations default to off. For reading, the notion-api skill in anthropics/claude-tag-plugins advises using `plain_text` for display, and `.text.content` together with `.annotations` when the structure is needed.